A 401 from a curl call that presents an OAuth token to the Claude API may come down to one header that raw requests don't get automatically. Anthropic's own curl example for `/v1/messages` omits any OAuth beta header, while the Python and TypeScript SDKs include one each time they use an OAuth or federation token. The thing to try on the failing request is `anthropic-beta: oauth-2025-04-20`.